**After the lookup: fetching a workspace and its instructions**

Once a lookup by Slack ID has returned a workspace's `slws_` ID, one more call reads the workspace itself. This Python SDK example passes that ID and prints the instructions setting:

```python
client = anthropic.Anthropic()

workspace = client.beta.organization.claude_tag.slack_workspaces.retrieve(
    "slws_011CZkZnWa7xPc3uJfZe5LgT"
)

print(workspace.settings.instructions)
```

Note that the argument is the Claude Tag ID rather than the ID that Slack assigned. The endpoint behind `retrieve` is Get Slack Workspace, part of the Claude Tag API, a beta that Claude Enterprise organizations alone can use.